The Authentication Guide is a reference file in the Zoom plugin, a partner-built Claude plugin for planning, building and debugging Zoom integrations. The plugin lives at `partner-built/zoom-plugin` in Anthropic's knowledge-work-plugins GitHub repository, and the guide sits among the references of its rest-api skill, at `skills/rest-api/references/authentication.md`. It describes three ways to authenticate against Zoom APIs: User OAuth 2.0, Server-to-Server OAuth, and JWT, which it marks as legacy.